A property-management app runs a maintenance-scheduling agent through Claude Models on Google Cloud (Anthropic managed). The agent keeps notes about each building under `/mnt/memory/`. The team wants to run the agent's tools on its own servers and keep those notes.

The notes live in memory stores, part of Claude Managed Agents (beta), and on this platform the two wishes conflict. On Claude Models on Google Cloud (Anthropic managed) and on Claude Platform on AWS, only sessions in a cloud environment, where Anthropic runs the sandbox, can use memory stores. They don't carry over to a self-hosted sandbox, where the team's own worker program executes bash and file tool calls.

On the Claude API, memory stores do carry over: the worker downloads them to `/mnt/memory/` and syncs them. On its current platform, the team keeps memory-dependent sessions in a cloud environment.